A home-automation hub lets Claude manage scripts on a small Linux box. The handler assumes that every request from Claude includes a command string, and it crashes with a missing-key error when one arrives without it.

Claude sets two input fields when calling the Claude API bash tool (`bash_20250124`), the tool through which it asks an application to run shell commands. The first, `command`, is the bash command to run, and it is required unless `restart` is used:

```json
{
  "command": "ls -la *.py"
}
```

The second, `restart`, is optional. Set to `true`, it asks for the bash session to be restarted:

```json
{
  "restart": true
}
```

A call with no `command` can therefore be valid. The hub's handler should look for `restart` first and read `command` otherwise.